**Skill frontmatter and invocation in a Claude Code plugin**

The frontmatter of a skill, the block between `---` lines at the top of its `SKILL.md`, controls who can invoke that skill in a Claude Code plugin. There are three possibilities: Claude, the user, or both. Claude invokes a skill by loading it when its description matches the task, and a user invokes it by running its command, such as `/my-plugin:review` for `skills/review/SKILL.md` in `my-plugin`.